# Questions after upgrading to Claude Code 2.1.334

**Why does Grep return files that it did not show before?**
Version 2.1.334 changed Grep to apply fewer ignore files in some sessions. Files that those ignore files used to hide can therefore appear in results.

**Why is Claude receiving an error about a hook's rewrite?**
This comes from a change to managed `PostToolUse` hooks. When a tool can't use the rewrite that such a hook supplies, Claude now gets an error saying so. To keep the rewrite, the hook has to return the tool's own output shape.

**Why was my git email refused?**
The account email check was extended in this release so that it also refuses your git email as a client's identity. The check also runs when you use an API key, Bedrock or Google Cloud's Agent Platform.

**Can the email check be stopped?**
Yes. Disabling the Privacy plugin stops it.

**Do `/desktop` and `claude --desktop` work on a Windows Arm computer?**
They do as of 2.1.334, which added both the slash command and the command-line flag on Windows computers with Arm processors. The following version, 2.1.335, added the same pair on Linux desktops.